**Q: My assumption is that smarter AI models need less security scaffolding around them. Is that how Salesforce's trust chief sees it?**

No, Meir Amiel argues the opposite. Amiel, Salesforce's President and Chief Trust and Infrastructure Officer, acknowledged in an interview Anthropic published on December 18, 2026 that models have become more capable. In his words, "as their capabilities increase, the bar for the surrounding system has to rise too." He also addressed timing: security, privacy, and controls "need to be built into the architecture from the beginning." For Amiel, greater model capability raises the demands on the system around the model.